An online hardware store regenerates the descriptions for a whole product category in one batch request. Its Go service sets `MaxTokens` to 200,000 and sends the `output-300k-2026-03-24` beta header. After the model ID changes to `claude-opus-5-6`, that request returns an error.

The output ceiling is the cause. Claude Opus 5.6 caps `max_tokens` in batch requests at 128,000, and the beta header doesn't lift that cap for this model. A batch request with any higher value returns an error, with or without the header.

The developer should request 128,000 tokens or fewer, for example by covering fewer products in each request. The parameter's spelling depends on the SDK: it is `MaxTokens` in Go and C#, `maxTokens` in Java and PHP, and `max_tokens` elsewhere. If one category really must come back as a longer single turn, that workload stays on its current model.